**I figured showing bidders what we pay now, or a target price, would get us sharper quotes. Why won't the supplier-quote-request skill in Claude for Manufacturing put that in the RFQ package?**

The skill's reasoning is that those figures, once inside a package, "hand every bidder the number to land just under." What the plant pays today, meaning the incumbent supplier's unit price, its PO number and its totals, is read only for the buyer's own comparison and belongs in the internal notes. A request to include a target price is refused, with the reason given. Four other items also stay outside the package delimiters as internal material: the candidate supplier list, the single-source finding, the missing-items list and the figures block.